Birdwatchers upload photos to a sighting log, and Claude suggests which species they saw. The developer has told each call to run the model in the United States and assumes this one choice also settles where stored data lives and where images get converted.

It doesn't, because Claude Platform's data residency feature, which is stable, has two independent settings. Inference geo governs where the model runs, request by request. It is set with the `inference_geo` parameter on the Messages API (Claude 4.6 and later models) or as a workspace default. Workspace geo governs where data is stored at rest and where endpoint processing, such as image transcoding and code execution, takes place. It is configured per workspace in the Claude Console when the workspace is created and can't be changed later. Currently `"us"` is its only available value.